# Troubleshooting: my Claude agent's cost rises with every turn

**Symptom.** An agent on the Claude API handles short tasks cheaply, but input token counts climb steadily during long runs.

**Cause.** Much of what a multi-turn agent produces is only a step toward something else: a screenshot captured to choose the next click, or a thinking block that leads up to a tool call. Unless managed, these intermediate tokens are carried into the input of each later turn, and the cost compounds. Bounding that growth is called agent-loop efficiency.

**Check 1: do your tools return more than the agent needs?** A bulky result joins the accumulating context. Replace a dump like `get_all_policies()` with a targeted call like `get_policy(claim_id)`, and offer `limit`, `fields` and `date_range` parameters so the model can narrow the output before it arrives.

**Check 2: how heavy are the images?** Measure one with the Anthropic Python SDK, where `MODEL` is your model ID and `b64` is the base64-encoded JPEG:

```python
n = client.messages.count_tokens(
    model=MODEL,
    messages=[{"role": "user", "content": [
        {"type": "image", "source": {
            "type": "base64", "media_type": "image/jpeg", "data": b64}},
        {"type": "text", "text": "Describe the visible damage."},
    ]}],
).input_tokens
```

**Check 3: is anything stopping oversize payloads?** The token counting endpoint gives the exact input count for a request and runs no inference. Compare that count with a limit you choose, then gate, truncate or reject the payload before you are billed for processing it. Note that `count_tokens` rejects server tools such as tool search.